**A colleague quoted "over 90% pass rate" for Claude Haiku 5.5 on agent tasks. What counted as a pass, and how did the older Haiku do?**

The figure comes from an Anthropic-internal set of 79 scripted tasks run as Claude Managed Agents sessions. Claude Haiku 5.5 passed 91% to 93% of attempts across three runs on October 8 and 9, 2026. Claude Haiku 4.5 passed 63% in a run on October 8.

Passing was all-or-nothing: the grader, Claude Sonnet 4.6, graded once and had to mark every line of the task's checklist as met. The rates therefore depend on that grader. The two models also ran as Claude Managed Agents serves them, not at equal thinking settings.